# Reference sheet: constants and codes for the `docx` library

The values below come from `docx-js.md`, the DOCX Library Tutorial used by the resume-generator demo in the anthropics/claude-agent-sdk-demos repository. The `docx` library generates Word files from JavaScript or TypeScript.

| Group | Values the tutorial lists |
|---|---|
| Underlines | `SINGLE`, `DOUBLE`, `WAVY`, `DASH` |
| Borders | `SINGLE`, `DOUBLE`, `DASHED`, `DOTTED` |
| Numbering | `DECIMAL` (1,2,3), `UPPER_ROMAN` (I,II,III), `LOWER_LETTER` (a,b,c) |
| Tabs | `LEFT`, `CENTER`, `RIGHT`, `DECIMAL` |

Two details are easy to confuse. A dashed underline is `DASH`, while a dashed border is `DASHED`. The name `DECIMAL` appears both as a list numbering format and as a tab type.

Tab types are used in a Paragraph's `tabStops` array, where each entry pairs a type with a position, for example `{ type: TabStopType.CENTER, position: TabStopPosition.MAX / 2 }`. The text then places `\t` between segments, as in `"Left\tCenter\tRight"`.

Page numbers use strings rather than the numbering constants. In a section's `properties.page`, the setting `pageNumbers: { start: 1, formatType: "decimal" }` also accepts `"upperRoman"`, `"lowerRoman"`, `"upperLetter"` and `"lowerLetter"`. The same object holds `size: { orientation: PageOrientation.LANDSCAPE }` and a `margin` with `top`, `right`, `bottom` and `left` values in DXA, the unit in which 1440 equals one inch.

The tutorial also gives character codes for symbols:

| Code | Symbol |
|---|---|
| `"2022"` | • |
| `"00A9"` | © |
| `"00AE"` | ® |
| `"2122"` | ™ |
| `"00B0"` | ° |
| `"F070"` | ✓ |
| `"F0FC"` | ✗ |

A code is passed as the `char` of a `SymbolRun`, as in `new SymbolRun({ char: "00A9", font: "Arial" })` for the copyright sign.